**Hiding projects from Chat and Cowork without losing them**

An administrator of a third-party (3P) Claude Desktop deployment may want projects out of view for a while, with the option of restoring them later. Projects can be hidden in both Cowork and Chat while remaining undeleted, and they reappear once the switch is back on. The way to do it is to give the value `false` to `projectsEnabled`, a setting introduced on 2026-10-29 in v4.4212.0.